**Q: We upgraded our Java app from Claude Opus 4.8 to Claude Opus 5 and changed only the model ID. We never call `.thinking(...)`, so thinking is still off, right?**

No, the default changed between those models. On Claude Opus 4.8 and Opus 4.7, a request without `.thinking(...)` meant no thinking. Claude Opus 5 has thinking on by default, so the same request now runs adaptive thinking, the mode in which Claude decides when and how much to think.

For Opus 5 in the Java SDK, leaving the call out is equivalent to adding this to the `MessageCreateParams` builder:

```java
.thinking(ThinkingConfigAdaptive.builder().build())
```

To turn thinking off on Opus 5 you have to send `ThinkingConfigDisabled`, which it accepts only at effort `HIGH` or lower.